**The case file is still here but its Transcript is gone**

*I opened a Safety Case from two months ago in our Amazon S3 bucket. The JSON in `review-cases/` is fine, yet the Transcript it points to has disappeared. Bug?*

That matches the expiry settings. In the Amazon S3 Case bucket for Enterprise Frontier Safeguards (beta on Claude Platform), Transcripts, the copies of the flagged messages in `transcripts/flagged/`, expire after up to 30 days. Files under `review-cases/`, `review-notices/` and `review-responses/` last far longer: 2,555 days, about 7 years, by default. A two-month-old Safety Case will therefore have outlived its Transcripts. When you need a Transcript for longer, copy it to other storage before it expires.